**New to Claude here. I want it to challenge me and show its thinking, but what do I actually type?**

Plain, explicit instructions are what Anthropic's AI Fluency Index report (February 2026) recommends. Under the heading of setting the terms of the collaboration, meaning telling Claude how you want it to interact with you, the report suggests lines like these:

- "Push back if my assumptions are wrong."
- "Walk me through your reasoning before giving me the answer."
- "Tell me what you're uncertain about."

The first covers being challenged, the second covers seeing the reasoning, and the third surfaces doubts. Add them up front, since expectations established early can change how the rest of the conversation goes.